**I turned on `disableAllHooks` in Claude Code and my custom status line vanished. Is that a bug?**

That's the intended behavior, and the key's name understates its reach. `disableAllHooks` turns off three things at once: hooks, a custom status line, and a custom `@` file suggestion command. Your status line disappeared for that reason, and if you had a custom command supplying `@` file suggestions, it's off as well.

The key can go in any Claude Code settings file. If you ever see these symptoms without remembering setting it, check all four places: `~/.claude/settings.json` (user), `.claude/settings.json` (project), `.claude/settings.local.json` (local), and the managed settings that your organization deploys.